**Does it matter which CPU architecture I build the Docker image for in the long-horizon coding agent demo?**

It matters. LEARNINGS.md in the `anthropics/riv2025-long-horizon-coding-agent-demo` repository, which was built for the AWS re:Invent 2025 demo and is now archived, says the agent's image must be ARM64 because AWS Bedrock AgentCore runs on Graviton. Always build with the platform flag:

```bash
docker build --platform linux/arm64 -t <ECR_URI>:latest .
```

Here `<ECR_URI>` is your ECR repository URI, which `make show-config` prints. If you leave the flag off, the build produces an amd64 image. That image fails to start, and it fails silently: no error is surfaced to GitHub or to CloudWatch, so neither place will point you at the cause.